Aura Intelligence already ran on AWS infrastructure when it adopted Claude in Amazon Bedrock. In Anthropic's case study, Aura technical leader Setareh Lotfi said: "We were already using AWS services, particularly SageMaker for our data science stack. Having Bedrock align with our existing tools reduced development complexity and enabled better collaboration between our data science and engineering teams."